# Code review: a launch script for Claude Code

A teammate proposes this script for local sessions on a Python project.

```bash
source .venv/bin/activate
export CLAUDE_ENV_FILE=./dev-env.sh
export CLAUDE_BASH_MAINTAIN_PROJECT_WORKING_DIR=1
export BASH_DEFAULT_TIMEOUT_MS=300
export BASH_MAX_OUTPUT_LENGTH=200000
# start Claude Code here
```

**Line 1: approved.** A virtualenv or conda environment should be activated before Claude Code launches.

**Line 2: approved.** An `export` in one Bash tool command is gone by the next. Setting `CLAUDE_ENV_FILE` to a shell script before launch makes variables persist, and a SessionStart hook can populate it dynamically instead.

**Line 3: confirm the intent.** This disables working-directory carry-over. Without it, a `cd` in the main session carries to later commands if the command exited 0, wasn't left running in the background, and ended inside the project directory or an additional working directory. If the worry is ending up outside those directories, Claude Code by default already resets to the project directory and appends `Shell cwd was reset to <dir>` to the tool result.

**Line 4: wrong unit.** The value is in milliseconds, so five minutes is `300000`. It applies to foreground commands when Claude passes no `timeout` parameter, replacing the two-minute default. `BASH_MAX_TIMEOUT_MS` caps what Claude requests, ten minutes by default, unless `BASH_DEFAULT_TIMEOUT_MS` is larger, in which case that value is the ceiling.

**Line 5: too high.** The maximum is `150000`, up from a default of 30,000. A failed command's excerpt comes from that many characters at the start of its output, and the variable applies only outside cloud sessions.